Usage-based Enterprise plans for Claude, a category that includes self-serve Enterprise, have no per-seat usage limits. Usage is based on consumption and is billed at API rates. Team plans and seat-based Enterprise plans differ: they have included usage limits, which members working in Claude or the terminal tool Claude Code can reach.